After the platform group at an e-bike manufacturer added a private connection from their VPC to Claude, the app developer started drafting a config flag to swap URLs between "inside the VPC" and "outside." The flag is unnecessary.

With AWS PrivateLink, a VPC reaches Claude Platform on AWS through an interface VPC endpoint. The base URL hostname, `aws-external-anthropic.{region}.api.aws`, is also the service's private DNS name. When private DNS is enabled on the interface endpoint, that hostname resolves to the endpoint inside the VPC. The SDK client and cURL requests therefore keep the same base URL they used before.

The condition matters, so the developer should confirm that private DNS is enabled on the endpoint. The string `com.amazonaws.{region}.aws-external-anthropic` is the endpoint service name, used when creating the endpoint, and does not replace the hostname.